**Q: Is `max_budget_usd` a hard ceiling? I want a guarantee that a scheduled run never costs more than my number.**

It is not an exact ceiling. In the Claude Agent SDK, `max_budget_usd` caps spend, but the run stops only once spend has already exceeded the budget, so a cycle can end over the cap. Its companion option, `max_turns`, caps the agentic loop.

Exceeding either limit ends the run with a terminal error result, `error_max_budget_usd` or `error_max_turns`. The Python SDK raises that result to your code as a `ResultError`, a typed exception added in `claude-agent-sdk` 0.2.140.

```python
from claude_agent_sdk import ClaudeAgentOptions, ResultError

options = ClaudeAgentOptions(max_turns=20, max_budget_usd=0.25)
```

The Claude Cookbook scheduled repository reviewer catches it in a narrow `except ResultError` path that exits non-zero.